Rafael runs an authorization server for Model Context Protocol (MCP) clients. He started adding the server's identity to login responses and appended a tenant name as a query string. Clients now reject those logins.

MCP proposal SEP-2468 (created 2026-03-25, Final) puts two MUST rules on the issuer (`iss`) parameter. It has to match exactly the issuer identifier advertised through metadata discovery. It also has to be a URL with the `https` scheme and no query or fragment components, per RFC 8414 Section 2.

If his metadata advertises `https://auth.example.com`, then `iss` must be that same string. A value such as `https://auth.example.com?tenant=a` breaks both rules, and `http://auth.example.com` does too. Rafael should remove the query string and send the advertised identifier unchanged. The current MCP specification is the authority on present requirements.